Zoom QSS (Quality of Service Subscription) provides a set of usage metrics alongside its quality metrics. The partner-built Zoom plugin for Claude lists six of them: Device (device type and model), Network (network type and quality), Signaling Region (the connection region), Client Version (the Zoom client version), Audio I/O (audio device info) and Video I/O (camera info). The plugin is part of Anthropic's knowledge-work-plugins GitHub repository.